**Picking up a newly installed plugin in an open Claude Code session**

Suppose a Claude Code session is open while a plugin gets installed from elsewhere: a second terminal runs `claude plugin install`, or a SessionStart hook does the installing. An improvement shipped on December 4, 2026 in version 2.1.337 enabled the open session to load such a plugin. The step that this made unnecessary for those installs was typing `/reload-plugins`.